A kitchen-renovation planner walks homeowners through stages: layout, then materials, then scheduling. Its developer wants the chat history condensed exactly when a stage ends, since only his app knows when that is.

Compaction on demand, in beta on the Claude API, leaves the timing to him. Compaction means replacing older turns with a summary that Claude writes on the server, and in the on-demand kind the developer triggers it by sending a request.

The code he writes is a compaction loop with two jobs:

1. Request the summary when a stage finishes, using the `compact-2026-09-04` beta header and the top-level `compaction` parameter.
2. Swap it in. The block that comes back goes first in `messages`, in place of the messages it summarizes.

Once the layout stage is compacted, later requests begin with the returned block and leave out the layout messages that it covers.